Volunteers run a network of amateur weather stations, and Claude reads their measurements through a tunnel to a private MCP server. Nobody is on call, so the maintainer wants a daily job that replaces the proxy's certificate about a month before expiry and otherwise leaves it alone.

One flag on the setup component of MCP tunnels on Claude Platform (research preview) covers this:

```bash
docker compose run --rm setup renew-cert --output dir:/path --renew-before=720h
```

`setup renew-cert` signs a new server certificate with the stored CA. The value `720h` equals 30 days, so the command is a no-op whenever more than 30 days of validity remain, which makes it safe on a fixed schedule. The flag matters: its default is `0`, which renews on every run. New certificates last `2160h` (90 days) unless `--cert-duration` says otherwise.